**Sending `system.message` with `client.beta.sessions.events.send` in Python**

`client.beta.sessions.events.send` delivers events to a Claude Managed Agents (beta) session, and it also carries system messages. Pass the session ID and an `events` list containing an entry whose `type` is `system.message` and whose `content` is a list of text items. The agent's primary model must support mid-conversation system messages.

```python
client.beta.sessions.events.send(
    session.id,
    events=[
        {
            "type": "system.message",
            "content": [
                {
                    "type": "text",
                    "text": "The user's current timezone is America/New_York.",
                },
            ],
        },
    ],
)
```